`gcloud auth application-default print-access-token` is the gcloud CLI command for checking that Application Default Credentials (ADC) are working. It prints an access token from ADC, the Google credential source that the SDK client for Claude Models on Google Cloud (Anthropic managed) gets its token from.

```bash
gcloud auth application-default print-access-token
```